**Q: Since `anthropic_beta_memory` is a beta resource, I take it I must list `agent-memory-2026-07-22` in `betas` myself or the calls will fail?**

No. The Anthropic Terraform provider always sends `agent-memory-2026-07-22` in the `anthropic-beta` header for this resource. The optional `betas` argument, a list of strings, is for values to send in addition to that one and to whatever the provider's own `betas` setting contains.

Changing only the resource's `betas` list updates the resource in place. If the API stops accepting one of the values you listed, correct the list and then run:

```shell
terraform apply -refresh=false
```